**Cancelling in Claude for iOS**

Claude for iOS lets you cancel a Pro, Max, or Ultra subscription that you bought through the app:

1. Open the side menu.
2. Tap the gear or your initials at the bottom.
3. Tap "Billing."
4. Select "Manage subscription" and follow the prompts for cancellation.

If the app has already been removed from the device, the App Store resource "If you want to cancel a subscription from Apple" has instructions to unsubscribe. Cancel at least 24 hours before the next billing date to avoid another charge.